**`compact_20260112` with a tool runner**

`compact_20260112` is the edit that requests server-side compaction at a token threshold on the Claude API. It goes in the request's `context_management` parameter and works with SDK tool runners. That includes the tool runners of the Python SDK (v1.0 and later) and the C#, Go, Java and PHP SDKs, none of which supports the client-side `compaction_control` parameter. TypeScript and Ruby tool runners, where `compaction_control` is deprecated, can pass the same edit.